Correction is level 1 of the four Community Impact Guidelines, the scale of consequences in the Code of Conduct of anthropics/claude-code-playground. It applies to the use of inappropriate language or other behavior deemed unprofessional or unwelcome in the community. The consequence is a private, written warning from community leaders that clarifies the nature of the violation and explains why the behavior was inappropriate. A public apology may be requested as well.